Moving from "how do I use this" to "what do I hand it next" takes only a few tries, even though the earliest tasks may feel somewhat awkward. That was Austin Lau's expectation in June 2026 for people taking up Claude Cowork. The way in that Lau, of Anthropic's growth team, proposed is to choose a single repetitive weekly task, run it through Claude Cowork, and look at the result.